**Archive Deployment on Google Cloud (Anthropic managed)**

On Google Cloud (Anthropic managed), Archive Deployment archives a Claude Managed Agents (beta) deployment through `claude.googleapis.com`. The project and the workspace ID are both part of the URL path, ahead of `/invoke/v1/deployments/`. The POST has an empty body, and its bearer token comes from `gcloud auth application-default print-access-token`.

```bash
curl https://claude.googleapis.com/v1/projects/$ANTHROPIC_GOOGLE_CLOUD_PROJECT/locations/global/workspaces/$ANTHROPIC_GOOGLE_CLOUD_WORKSPACE_ID/invoke/v1/deployments/$DEPLOYMENT_ID/archive \
    -X POST \
    -H 'Content-Length: 0' \
    -H 'anthropic-version: 2026-10-21' \
    -H 'anthropic-beta: managed-agents-2026-04-01' \
    -H "Authorization: Bearer $(gcloud auth application-default print-access-token)"
```